The `pre-meeting` skill, part of Anthropic's Claude for Financial Advisors plugin, gathers meeting notes from Zocks, which it treats as the meeting-intelligence tool, or from the CRM. It reads recent correspondence from Gmail or Outlook and takes the household's plan snapshot from the planning platform, MoneyGuide. It also researches the topics of the upcoming meeting in a connected research platform, with Capital Group given as an example.